**What sec-default's environment pin does not reach**

Claude Code's `sec-default` mod refuses a person's plugin only for variables that managed `env` sets or that appear among its pinned names. Any other variable is outside its reach, and a person's plugin may write it with `$.env.set`. Children that the engine starts afterwards begin from the environment as written. Those children include Bash, an MCP server, a process run by `$.process.run`, and a person's own hook.